While reviewing what her analysts can use in Claude for Government, budget office manager Keiko Halvorsen found a connector and two plugins that nobody on her team remembered adding. She wanted to edit one of them and found she could not, even though she is the organization owner.

These items came from the tenant, the level above her organization. On the organization-level Config page, which Keiko opens through **Settings > Config** in the organization view of the admin portal, connectors and plugins that the tenant has added carry the label **Inherited from your tenant**. They cannot be changed from that page.

Keiko does have one option within her own organization. If she adds a connector or plugin with the same name as an inherited one, hers takes priority over the inherited version for her organization's members.